A Transcript in Enterprise Frontier Safeguards (beta) looks different when the flagged message in a Safety Case comes from Claude Managed Agents: it holds the session's ID where the prompt and response would otherwise be. Reviewing such a message takes up to three steps. First, take the session ID from the Transcript file, or read the message through the Safety Cases API. Next, list the session's events using a Developer API key that can view sessions in the Safety Case's workspace. Finally, if the session has threads, list each thread's events too.